At a retail chain, a program manager has approval to bring Claude to the company and has to decide who gets access first. One option is to open it to everyone on the same day. Another is to begin with the handful of colleagues who are already eager to experiment.

Anthropic's on-demand webinar "Enterprise Readiness: A CISO's Guide to Deploying Claude" points to the second option. According to Anthropic, the strongest enterprise rollouts start with an organization's innovators, and the strongest programs run a scoped beta with internal early adopters. A scoped beta is a trial kept within set limits.

Following that advice, the manager would pick out the company's early adopters and run the limited trial with them first. The webinar explains why Anthropic favors this approach as part of its topic on how successful rollouts scale.